**Q: I was browsing financial connectors for Claude and figured the LSEG one only handles interest rate curves. Have I got that wrong?**

Yes, interest rates account for only one of four curve tools. The Claude marketplace listing for the LSEG (London Stock Exchange Group) Connector names `interest_rate_curve`, `credit_curve`, `inflation_curve` and `fx_forward_curve`. Besides interest rates, then, the names point to curves for credit, for inflation and for foreign exchange (FX) forwards. Three of the four follow a simple subject-plus-`_curve` pattern with no market prefix, while `fx_forward_curve` shares its `fx_` prefix with the connector's other currency tools, such as `fx_spot_price` and `fx_forward_price`.